It is late in a migration, and Omar, a site reliability engineer, needs to widen one Claude Tag network rule from a terminal. The rule should cover both `example.com` and the names under it, and he doesn't want to write a program for a one-off change.

A single curl call to Update Bundle Domain does it. This beta Claude API endpoint edits a Bundle Domain, which is a Bundle's network rule. Omar sets `BUNDLE_ID` (starting with `capp_`), `DOMAIN_ID` (starting with `apr_`) and `ANTHROPIC_API_KEY`, then runs:

```bash
curl https://api.anthropic.com/v1/organizations/claude_tag/bundles/$BUNDLE_ID/domains/$DOMAIN_ID \
    -H 'Content-Type: application/json' \
    -H 'anthropic-version: 2026-10-21' \
    -H 'anthropic-beta: experimental-claude-tag-2026-10-21' \
    -H "Authorization: Bearer $ANTHROPIC_API_KEY" \
    -d '{"match": {"hosts": ["example.com", "*.example.com"]}}'
```

The key travels as a bearer token in `Authorization`. Only `hosts` appears in the body, so the action, methods, path patterns and ports are left unchanged.